**Personal accounts and older versions fall outside an owner's Claude Desktop settings**

Someone using a personal account in Claude Desktop isn't bound by what an Enterprise owner chose for things like workspace folders, local MCP servers or desktop extensions, because those choices travel with the organization's account. A copy of the app older than version 4.29.0 doesn't meet the requirement for them either. Both conditions hold for the Claude Desktop controls that owners set in Organization settings, which are in beta and offered on the Enterprise plan.